Sofia leads trust and support engineering at a writing-assistant company that registers its users with the Claude platform. She wants her admin tool to show any limits that Anthropic has put on a user, and to keep working if a new kind of limit appears.

The User Profiles API on the Claude platform models such a limit as a `UserProfileEnforcementAction`: a limit that Anthropic has placed on the entity a profile represents and has not yet resolved.

```
UserProfileEnforcementAction = UserProfileEnforcementActionRestriction or UserProfileEnforcementActionBan
```

The two variants are discriminated by the `type` field, which is `restriction` or `ban`, so Sofia's tool branches on that field. More types may be added. When her code meets a `type` that it does not recognize, it should read the action as `restriction`.